**Request 1 goes out before our connector finishes loading. Request 2 has its tools plus a prompt paragraph about them. We never touch `messages`, so why is the Claude API flagging kind `multiple`?**

Because both `system` and `tools` changed. Preserved thinking's prefix check covers them as well as `messages` when it verifies that the conversation before a replayed `thinking` block is unchanged. Re-rendering both with the messages untouched is the pattern `system_and_tools_changed`, whose kind is `multiple`. A connector landing on the second request is one typical cause. A restart or resume that re-derives both values is another, so inspect startup, resume and reconnect paths.

The fix is to store the prompt and tool text as sent and replay them, across restarts and across model switches alike.